**Every call to `claude-fable-5-2` fails with a 400 `invalid_request_error`, while Opus 5.5 works. Our workspace is on Legacy ZDR. Related?**

Yes. Claude Fable 5.2 requires 30-day data retention, and it isn't offered under a legacy zero data retention (Legacy ZDR) arrangement unless Anthropic expressly authorizes it. An organization or workspace running Claude Opus 5.5 under Legacy ZDR sees every Claude API request to Claude Fable 5.2 rejected with that error until the retention question is settled.

You have two routes: enable 30-day retention for a workspace, or contact your Anthropic account team about eligibility. Sort this out before any other migration step and before switching traffic.